A plant manager looks at an inquiry with five parts, three that suit the shop and two that do not. He asks whether the skill has to call the whole inquiry a yes or a no.

On the claude-for-manufacturing plugin's intake form, the `recommendation` field can be `bid`, `no_bid` or, from contract version 7, `partial`, meaning some lines bid and some not. It is the roll-up of each line's `line_recommendation`, and it is never a decision.

Once `recommendation` is set, two more fields are required. `recommendation_reasoning` is a list of strings. `constraint_violations` is a list of objects, each giving the constraint, the requested value, the plant capability, the source and `is_hard_disqualifier`. For his inquiry, the manager would see `partial`, along with the reasoning behind it.